A cleanup script that fires twenty parallel archive calls would exceed one of the Claude Managed Agents (beta) limits if the resources being archived are environments. For that resource an organization may have a maximum of 5 concurrent, and 60 requests per minute in total, whatever the operation. A worker pool of five or fewer, paced to an average of one call per second or slower, fits both numbers. These figures are the rate limit for all Environments operations.